Hotel guests will soon get neighborhood tips generated inside a Java reservation system. The developer wants Claude Opus 4.6 through the hotel's AWS account and wonders whether Amazon Bedrock needs a separate client class.

In Anthropic's Java SDK the client type stays `AnthropicClient`. One builder call, `.backend(BedrockBackend.fromEnv())`, directs it to Bedrock with the default AWS credential provider chain. The reply comes from `message.content()`.

```java
import com.anthropic.bedrock.backends.BedrockBackend;
import com.anthropic.client.AnthropicClient;
import com.anthropic.client.okhttp.AnthropicOkHttpClient;
import com.anthropic.models.messages.Message;
import com.anthropic.models.messages.MessageCreateParams;

void main() {
    AnthropicClient client = AnthropicOkHttpClient.builder()
        .backend(BedrockBackend.fromEnv())
        .build();

    Message message = client
        .messages()
        .create(
            MessageCreateParams.builder()
                .model("global.anthropic.claude-opus-4-6-v1")
                .maxTokens(256)
                .addUserMessage("Hello, world")
                .build()
        );

    IO.println(message.content());
}
```

The SDK version matters for this model. The newest release defaults to API version `2026-10-21`, which models numbered 4.6 or lower don't support on Bedrock and can reject with a 400 error. Install and pin the last major version before it.